A participant in Anthropic's agent-sdk-workshop may already know what agent they want to build and have no need for a prepared scenario. What that person needs is an empty starting point plus access to every component the workshop supplies, so that the agent can be shaped around their own use case. The breakout exercise that offers this blank canvas with the full component library is called Freeform, also titled "Build Your Own".